**Giving in to a cease-and-desist letter without conceding the theory**

When a claim is colorable, stopping costs little and a fight is not worth having, the recipient can confirm compliance in writing, keeping that confirmation narrow and conceding nothing about the sender's broader theory. The risk is a concession the sender may cite later, along with possible encouragement of further assertions. In the cease-desist skill of the ip-legal plugin, part of Anthropic's claude-for-legal repository, this path is option A, "Comply quickly."